The tool runner (beta) in the Claude SDKs executes tools on Claude's behalf in an automatic loop, and those tools can come from an MCP server. Each of the seven SDKs with a runner (Python, TypeScript, Java, Go, Ruby, PHP and C#) can turn an MCP server's tools into runner tools. Writing your own bridge between the server and the runner is unnecessary.